A selected row in Claude Code's agent view (research preview) that reads `space to send it a prompt` belongs to a copied conversation that hasn't been given a task. Press `Space` on it in `claude agents`, or run `claude attach <id>` from the shell, to supply the first instruction. This waiting state follows a bare `/fork`. Adding the task to the command, as in `/fork open a draft pull request with the work so far`, gets the copy going right away.